As many as a third of heart failure patients had opportunities for improved optimization in guideline-directed medical therapy, that is, medication management that follows clinical guidelines. That finding emerged during the first month of deployment at the University of Texas Medical Branch (UTMB), according to Anthropic's customer story. It came from the patient-identification platform that Qualified Health built with Claude Sonnet 4.5 and deployed in partnership with the University of Texas System.